**How the Chat SDK quickstart fills its sidebar without server storage**

The server in the `managed-agents/chat-sdk` quickstart of anthropics/claude-quickstarts keeps no data of its own, yet the chat page still has a sidebar of conversations. It manages this because each conversation is a Claude Managed Agents session and the sidebar is backed by the sessions API. Listing existing sessions, creating a new one and replaying an earlier one all come from the module that acts as the sidebar's data source, `src/sessions.ts`.